Students in a chess-coaching app discuss a game move by move, and by the endgame the coach is slow to start answering. The developer wants to stop uploading the whole history each time and hopes the bill will shrink as well.

Message threads, a beta feature on the Claude Platform, stop the resending while a thread lasts, which lowers time to first token. Cost stays where it was, because the model still reads the whole conversation. The savings come from prompt caching, so `cache_control` stays on every request, threaded or not.

Threads also limit how history can be shortened. They don't support compaction on demand or most context editing. One form of threshold compaction, which shrinks the conversation at a set token count, is accepted on the Claude API, Claude Platform on AWS, and Claude in Microsoft Foundry.